The Claude Cookbook guide "Summarization with Claude" (August 7, 2024) covers five working topics. It shows how to craft effective summarization prompts, how to extract specific metadata from documents, and how to handle documents longer than typical token limits. It then explains how to evaluate summary quality with automated methods, naming ROUGE scores and Promptfoo custom methods as examples, and how to improve summarization performance iteratively. General tips on optimizing summarization workflows round out the guide.